**`interception-ca.crt` and `serving-ca.crt` on a runner**

These two files hold the certificate authority (CA) certificates of the Claude Code self-hosted Agent Proxy, a public beta feature. Add both to the system CA bundle of each self-hosted runner, with exactly one certificate per file. For CAs that the proxy's CA script made, confirm that the fingerprints match those on the proxy's machine. Run this command for each CA file, on that machine and in a container from the runner image:

```bash
openssl x509 -noout -fingerprint -sha256 -in interception-ca.crt
```

A TLS terminator's CA is compared with the fingerprint from that CA's owner instead.